# Claude Code with other model providers: the January 5, 2027 changes

Claude Code and Claude Desktop can work through a third-party provider, or through an organization's own model provider or server. Claude Code 2.1.359, released on January 5, 2027, made several improvements that apply only under such conditions.

Two of them concern auto mode, in which a safety check reviews actions. The first applies on third-party providers and involves subagents, the separate agents to which Claude hands work. A subagent may still be running while the user types new instructions. After the change, when Claude messages a running subagent, the safety check of that subagent's actions also reads what the user typed since the subagent started.

The second applies in Claude Desktop with an organization's own provider or server. In a plan that Claude starts, connector tools that the user had already allowed were changed to run after auto mode's check, without a prompt. The check still comes first, and the change covers tools that were already allowed.

A third improvement, under the same Desktop and provider conditions, concerns large PDFs. For a PDF over 20 MB with up to 10 pages, Claude was given sight of the pages at the first read, along with their text. This included Claude Desktop's chats.

One further Desktop change in the release was not tied to a provider. The `/loop` command in the Claude Desktop app ends with the session, whereas a scheduled task keeps running. Version 2.1.359 had Claude explain this difference when cloud scheduled tasks aren't available.